SEP-985, a Model Context Protocol (MCP) proposal created on 2025-07-16, set out to loosen a rule in the MCP spec of that time. The spec then required a server returning HTTP 401 Unauthorized to use the WWW-Authenticate header to indicate where its OAuth 2.0 protected resource metadata was located. SEP-985 proposed relaxing this so that MCP's handling would line up with RFC 9728. The proposal is now Final and historical, and present-day requirements come from the current MCP specification.